**Train up, test not up**

A round of hill-climbing on a Claude-powered app can raise the score on the train cases, which the analyzer read when diagnosing failures, and leave the test score unimproved. Under `/claude-api hillclimb` that change is not kept. It gets reverted, and the following round approaches the problem from another direction. Improvement on cases read while iterating is part of the process, while the test-set delta is the outcome. The name for this pattern is overfitting to the analyzer's cases.